Farid runs operations for a small logistics platform. He wants an internal API checked on a regular schedule, but the API is private, and he would like to avoid rewriting the tests his developers already put in their Postman collection.

The component for this is api-monitoring, included in the Postman plugin for Claude. It is for setting up recurring API checks, and it covers reaching private APIs through a self-hosted runner, which addresses Farid's access problem. It reuses collection assertions, so the checks already written in the collection carry over. Later work falls under the same component: api-monitoring is also for running a Postman Monitor, diagnosing one, or changing its schedule, for instance if Farid decides the checks should run more often.